**Postmortem: a growing bill from a Claude agent that calls tools**

*Background.* A ticket-triage agent on the Messages API uses adaptive thinking, in which Claude decides how much to reason before it answers. Claude reasons between tool calls, whether it makes one or several, and carries that reasoning into later turns. The application's job is to return the thinking blocks correctly.

*What happened.* Costs rose after a release that made three changes.

1. **Toggling the thinking type.** To save money, simple turns switched the type from `adaptive` to `disabled` on a model that accepts both. Changing the thinking type between requests makes cached messages miss in the prompt cache.
2. **Rewriting the tool list mid-conversation.** Thinking blocks sent back from earlier turns go through checks called preserved thinking, which determine whether Claude can use them. Edits to the system prompt, the tools or earlier messages can make later blocks invalid.
3. **Allowing longer conversations.** Earlier thinking blocks stay in the conversation, count as input and occupy the context window. Which of them are kept differs by model, and the team had never checked its own.

*Fixes.*

- The thinking type now stays constant. Savings come from effort, the control over how many tokens Claude spends on a response. Lower effort trades depth for speed and cost while the model stays the same.
- History edits are compared with the preserved thinking rules before they ship.
- Thinking block clearing frees context space in long conversations.

*What was not changed.* The agent still appends each response whole and unmodified, empty thinking blocks included, because the blocks are required when tool results are returned.